A developer at a small logistics software company maintains his organization's listing in the MCP directory. The listing's sign-in details changed last week, and he wants to know whether someone touched the client secret or only a request header before he starts asking teammates one by one.

Claude's Compliance API records this in its activity feed. He lists the listing's update activities:

```
GET /v1/compliance/activities?activity_types[]=mcp_directory_server_updated
```

For a credential action (`credential_set`, `credential_rotated` or `credential_cleared` in the `action` field), the optional `credential_types` array names the kinds of credential that changed: `client_id`, `client_secret`, `header` or `unspecified`. That tells him what category of credential changed. It cannot tell him the new secret or which header was involved, because credential values, client IDs and header names aren't recorded.